**A merge at the compaction boundary and how to avoid it**

If the summarized range ends on a `user` message and the retained range begins with another `user` message, the Claude API folds the second into the first. The same merge occurs when the retained range opens with a `role: "system"` entry from mid-conversation. Either case breaks a condition for keeping thinking valid on models with preserved thinking, `claude-haiku-5-5` among them. A simple approach is to take a request you sent earlier and compact exactly its `messages`; what remains starts with Claude's answer. This boundary requirement is the first-kept-message rule of compaction (beta header `compact-2026-09-04`).